**Q: I found the Claude Code instructions for OpenTelemetry, the ones with `CLAUDE_CODE_ENABLE_TELEMETRY`. We call the Claude API directly and also run Managed Agents. Is that the guide for those too?**

No, that guide covers Claude Code itself. Its OpenTelemetry (OTel) setup, with `CLAUDE_CODE_ENABLE_TELEMETRY` and the exporter variables, is how you export usage, cost and tool activity data from Claude Code. The Claude API and Managed Agents have separate documentation, titled "OpenTelemetry for the Claude API". Follow that one for your direct API calls and your Managed Agents, and use the Claude Code monitoring setup for the developers who work in Claude Code.